**Telling child threads from the primary thread**

*I'm just starting with multiagent sessions in Claude Managed Agents. I need a subagent's thread ID so I can stream it. How do I find which thread is a child in Python?*

List the session's threads and check `parent_thread_id`. It is non-null on child threads and null on the primary thread, which Python represents as `None`. With the Python SDK (Managed Agents is in beta), this picks the first child in the list:

```python
child_thread = next(
    thread
    for thread in client.beta.sessions.threads.list(session.id)
    if thread.parent_thread_id is not None
)
```

Afterward, `child_thread.id` is the value you pass when opening that thread's event stream.